**Q: The TRES Finance plugin for Claude Code is just an MCP connector, right? Nothing else in the package?**

No, the connector is only one part. The TRES Finance plugin bundles 20 skills in its `skills/` folder, among them `tres-tx-story`, `tres-recon-gaps` and `tres-cost-basis`. The TRES Finance MCP (Model Context Protocol) connector sits in a `.mcp.json` file at the plugin's root. A `.claude-plugin/` folder holds two files: `plugin.json`, with the plugin metadata and userConfig, and `marketplace.json`, with the marketplace listing. An abridged layout looks like this:

```
tres-finance-plugin/
├── .claude-plugin/
│   ├── plugin.json
│   └── marketplace.json
├── skills/
├── .mcp.json
├── CHANGELOG.md
├── LICENSE
└── README.md
```